**Keeping a passed-on query string intact in the PHP SDK**

A key like `page.token` gets renamed when a query string goes through one PHP function, and the encoding of arrays and values changes under two. The renaming comes from `parse_str()`; the encoding changes come from it and from `http_build_query()`. Applying either one in new code to a query string that the Anthropic SDK for PHP passes on is an "Important" finding under `REVIEW.md` in anthropics/anthropic-sdk-php.